**Mapping team names to prompts in a Python routing workflow**

To route tickets among several teams, a program needs a lookup from team name to prompt. The Claude Cookbook's "Basic workflows" recipe, dated December 19, 2024, uses a plain dictionary with the lowercase keys "billing", "technical", "account" and "product". Its `route` function lowercases the model's selection before looking it up:

```python
route_key = extract_xml(route_response, "selection").strip().lower()
selected_prompt = routes[route_key]
```

Here `extract_xml` is a helper imported from the recipe's `util` module, and `route_response` is the reply from the team-selection call. The dictionary is named `support_routes`, and a loop over the tickets handles each one with `response = route(ticket, support_routes)`. This is demonstration code rather than production code.